The consolidated dataset contract is a file in the claude-for-manufacturing plugin, found in the GitHub repository anthropics/claude-plugins-official. At contract version 6, it defines the working file that the `data-consolidate` skill emits. Every data-dependent skill consumes that file as its default source, though not its only one, and `custom-connector` uses it as its mapping target. The contract serves two skill chains: chain 1, RFQ to quote, at step 2, and chain 3, Morning plant pulse, at step 1. It names the tabs and columns of the file.